Wen, tidying her workstation, suspects that helper sessions from yesterday's Claude Code run are still alive. She had started the lead (the coordinating session) of an experimental Claude Code agent team outside tmux, which puts teammate panes in a `claude-swarm` session on a separate tmux server. Ending it takes three shell steps.

First, list tmux's sockets and look for `claude-swarm-` followed by the lead's process ID:

```bash
ls "${TMUX_TMPDIR:-/tmp}/tmux-$(id -u)/"
```

Second, check that the lead has exited, replacing `<lead-pid>` with the ID from the socket name:

```bash
ps -p <lead-pid>
```

She continues only if the output shows just a header line. A listed process means that team is still running, so she skips that socket.

Third, end the session with the same ID:

```bash
tmux -L claude-swarm-<lead-pid> kill-session -t claude-swarm
```

The message `no server running` means the session has already ended.